**I keep seeing MCP Memory in the Claude marketplace. I assume it's a plain store that treats every saved fact the same forever. Is that right?**

That doesn't match how Mnemoverse, the plugin's maker, presents it. Mnemoverse describes MCP Memory as "Hosted persistent memory for AI agents that learns which facts help and lets the rest fade." The description makes three claims. The memory is hosted, it is persistent, and it is selective: it learns which facts are helpful, and the other facts are allowed to fade. This is the developer's own characterization of the plugin, taken from its listing in the Claude marketplace on claude.com.